**Recipe: a PHP background worker that calls a beta endpoint and logs rate limits**

*Situation.* A queue worker uses the Claude API PHP SDK with a key that isn't scoped to one workspace. It calls the beta messages API and records rate-limit headers after each job.

*Ingredient 1: the workspace.* Passing `workspaceID:` on every `create()` call is one option. This worker sets the header once, for the whole client, with a middleware: a closure that adjusts each outgoing request and then hands it to `$next`. The header added this way also reaches the tool runner and the Managed Agents methods, while any call that supplies `workspaceID:` still overrides it.

*Ingredient 2: raw access.* `$client->beta->messages->raw` behaves like `$client->messages->raw`: it returns the HTTP response and takes one array of camelCase keys. The only addition is the `'betas'` key.

```php
use Anthropic\Client;
use Psr\Http\Message\RequestInterface;
use Psr\Http\Message\ResponseInterface;

$workspaceMiddleware = function (RequestInterface $request, callable $next): ResponseInterface {
    if (!$request->hasHeader('anthropic-workspace-id')) {
        $request = $request->withHeader('anthropic-workspace-id', 'wrkspc_...');
    }

    return $next($request);
};

$client = new Client(requestOptions: ['middleware' => [$workspaceMiddleware]]);

$response = $client->beta->messages->raw->create([
    'model' => 'claude-opus-5-6',
    'maxTokens' => 1024,
    'messages' => [['role' => 'user', 'content' => $jobText]],
    'betas' => $betas,
]);

$remaining = $response->getHeaderLine('anthropic-ratelimit-requests-remaining');
$reset = $response->getHeaderLine('anthropic-ratelimit-tokens-reset');
$message = $response->parse();
```

Here `$jobText` is the queued input and `$betas` holds the betas the worker has opted into.

*Notes.* The `hasHeader()` check means the closure fills in `anthropic-workspace-id` only when the request lacks it. When the call fails, `$response` is never assigned, so the worker's error handler reads the headers from the caught exception's `$e->response`.